**Which tools does Motion's Claude plugin expose, and how many?**

Motion Creative Analytics, the Claude marketplace plugin that connects Claude to Meta ad data for analyzing ad creative and competitor ad libraries, provides 14 tools. Its listing gives them in this order:

- `get_auth_context`
- `get_creative_insights`
- `get_demographic_breakdown`
- `get_workspace_brand`
- `get_workspace_competitors`
- `search_brands`
- `get_brand_by_domain`
- `get_inspo_brand_context`
- `get_inspo_creatives`
- `get_creative_summary`
- `get_creative_transcript`
- `get_glossary_values`
- `get_reports`
- `submit_feedback`

Twelve of the names begin with `get_`. The two exceptions are `search_brands` and `submit_feedback`.